The Claude Console's **Settings > Workspaces** page covers four tasks for Claude Models on Google Cloud (Anthropic managed):

- Creating more workspaces
- Renaming a workspace
- Archiving a workspace
- Finding a workspace's ID, which starts with `wrkspc_`

Renaming and archiving work for any workspace except the Default Workspace, the one that setup creates. To reach the page, click **Open Claude Console** on the Claude page in the Google Cloud console.